How many turns of reasoning did a conversation lose, when did the loss begin, and which patterns appeared? For captured Claude API traffic on a model with preserved thinking, where editing earlier history invalidates later thinking blocks, a replay script answers all three for each conversation. Because it identifies a dropped block by signature, a block that moved is not counted twice, and the block's path is still retained. The script is `drop_block_probe.py`, and it reports `distinct_dropped_blocks`, `first_break_turn` and the patterns.